# How to hand claude.ai export files to the Claude Desktop import wizard

The import wizard in Claude Desktop on third-party (3P) can read a claude.ai export from disk through **Choose file…**. The wizard is available only when your administrator sets `claudeAiImport` with `enabled` set to `true`. If the administrator also lists organizations in `allowedOrganizationUuids`, importing from a file is turned off and you can import only by signing in to claude.ai.

## Prepare the files

1. Keep each `.zip` file as you downloaded it. Don't rename it, and don't compress it again.
2. On Windows, check that each file's full path is under 260 characters. Moving the file to your Downloads folder is one way to shorten the path.
3. Check how many files the export came in. If there is more than one `.zip` file, choose all of them together.

## Read the result

**That doesn’t look like a claude.ai export** calls for a check of your selection. Choose the export's `.zip` file as downloaded, and include every `.zip` file of a multi-file export in the same selection.

A code such as `IMPORTER_EXIT` means that the import failed and the wizard has no specific message for the cause. The code comes with **Import failed**, **Your claude.ai export didn’t import**, or **Couldn’t import this export**. Your export can still be valid, so check the files against steps 1 and 2, then run the import again from **Settings > Import & export**. People who can import only by signing in see a message that asks them to sign in and fetch the export again.